**Pointing at a subfolder**

Nadia's Claude plugin for translation glossaries isn't at the top of her GitHub repository. It sits in a `glossary` folder next to unrelated code, and she is thinking about creating a new repository just to list it.

She can leave it where it is. On the **Source** step of a plugin submission in the developer portal for Anthropic's directory (claude.ai/directory/manage), **Repository** accepts the GitHub repository's URL or the short form `owner/repo`. The optional **Plugin path** field names the folder that holds `.claude-plugin/plugin.json` when the plugin isn't at the repository root, so Nadia enters `glossary`. Pasting a link to a folder on a branch fills in the path and branch automatically, unless the branch name contains a slash, in which case she should type the branch name herself.